**Q: I like Claude Code's spinner but wish it showed a running count next to "Thinking". Would I have to rebuild the whole spinner?**

No. A mod (a plugin whose event handlers, called hooks, run inside Claude Code) can keep the built-in spinner and add text after its word. Register a `ui.render` hook filtered to the `Spinner` component, and pass a `suffix` prop along. This JavaScript goes in `hooks/register.js`:

```javascript
let calls = 0

export function register(on) {
  on('tool.call', async ($, e, next) => {
    calls += 1
    $.ui.invalidate('ui.render')
    return next(e)
  })

  on('ui.render', { component: 'Spinner' }, async ($, e, next) => {
    return next({ ...e, props: { ...e.props, suffix: ' · tool calls: ' + calls + '…' } })
  })
}
```

The `ui.render` hook runs each time Claude Code draws the spinner, while the `tool.call` hook updates the shared count. The line then reads like `Thinking · tool calls: 3…`.